On the first morning of term, a school-software vendor's admin clears a backlog of staff asks for more Claude budget with a "grant all" button. The button fires its calls in parallel and refreshes the budget table after each one. Partway through, responses turn into 429 Too Many Requests.

The organization has passed the rate limit of the Spend Limits API, which serves Claude Enterprise organizations only. The limit is 60 requests per minute per organization, and all eight endpoints share it: the four under `/v1/organizations/spend_limits` and the four under `/v1/organizations/spend_limit_increase_requests`. Each approve call and each refresh of `GET /v1/organizations/spend_limits/effective` therefore draws from the same 60. The developer should queue the approvals, pace them to stay under the limit, and refresh the table once at the end. Any other tool in the organization that calls these endpoints counts toward the same limit.